`traces.max_content_bytes`, a field of the `anthropic_telemetry_destination` data source in the Anthropic Terraform provider, limits the bytes of content in one exported span. For this limit, "content" has a specific meaning: it covers the prompts sent to a model and the model's responses, along with the inputs and outputs of tools.